After a weekend tournament, a youth soccer coach sits down at his Mac and finds a long run of texts from parents. He does not want to read each thread from the top; he wants to know what came in and which items matter most.

Read and Send iMessages, an extension in the Claude marketplace, is built for this kind of request. Once it is added and he has granted permission through the macOS security prompts, he can ask Claude to summarize his recent messages and to help him understand what is most important in them. He might type: "Summarize my recent messages and tell me what's most important." The extension connects Claude to Apple's Messages app on macOS, and its tools include `read_imessages` and `get_unread_imessages`.